ZDR (zero data retention) eligibility does not extend to Claude Managed Agents, which is in beta. A single exception exists: self-hosted Managed Agents under Legacy ZDR. A Managed Agents session is a stateful resource, and its transcript persists until you delete it, so removing a transcript is an action that the developer takes.